**Resumable Messages (beta): resume the turn, don't stitch**

Resumable Messages are a beta capability of the Claude Messages API that lets one turn span several requests. Enabling them alters a cut-off response: the block that was incomplete when generation stopped does not appear in `content`. A manual approach that joins text from a series of "please continue" requests can therefore lose text. For any request that enables the beta, the correct method is the resume-a-turn procedure that belongs to Resumable Messages.